`deployments/nightly.md` is an example deployment for `ant apply` (`ant` CLI 1.30.0 or later) that runs a Claude API agent on a cron schedule with a memory store attached:

```markdown
---
name: Nightly review
agent: ../agents/reviewer.md
environment_id: ../environments/cloud.yaml
resources:
  - path: ../memory_stores/review-notes.yaml
    access: read_write
schedule:
  type: cron
  expression: "0 3 * * *"
  timezone: America/Los_Angeles
---

Review any open pull requests. Start with the oldest.
```

The `resources` entry names the memory store by path and sets `read_write` access. The closing prose is the message that starts each session.